SDK and tool rules form part of the special cases of Resumable Messages, the Claude API beta that resumes paused turns (header `resumption-2026-10-08`). On the SDK side, the streaming helpers move an incomplete block out of `content` and into `incomplete_content`, a field that a raw stream does not fill. On the tool side, a response that ends with `tool_use` has its `content` added to the turn's `assistant` message, and the client tool rules then apply, because earlier responses in the same turn can contain tool calls too.